Someone looking to buy or rent a home in Singapore can search listings, weigh them against each other and check details without leaving a chat with Claude. The listings come from ANJU (anjuspace.com) and span four kinds of housing: HDB flats, condos, executive condos and landed houses. The Claude marketplace plugin that provides this is called ANJU Singapore Property Search.